Each report from a materials-science literature reviewer consumes roughly one million input tokens and 100,000 output tokens on Claude Fable 5.1. The lab's developer is asked whether another version in the same family would lower the cost per report.

Claude Fable 5.2 has the lower rates: $8 for base input and $40 for output per million tokens. Claude Fable 5.1 and Claude Fable 5 both charge $10 and $50. At the same token counts, a report costs $12 on Claude Fable 5.2 and $15 on either older version.

Claude Mythos prices follow the same split. Claude Mythos 5.2 is $8 / $40, while Claude Mythos 5.1 and Claude Mythos 5 are $10 / $50. The Mythos models are limited availability, open only to organizations verified through Anthropic's verification programs, so the lab cannot simply switch to one.